**I'm sketching an AI workflow over our Zoom data and can't tell whether I need MCP, the REST API, or some mix. I assumed the Zoom plugin's setup-zoom-mcp skill is only useful once you've already committed to MCP. True?**

No, the choice itself is part of what it covers. The setup-zoom-mcp skill in the partner-built Zoom plugin, in Anthropic's knowledge-work-plugins repository, is meant for three situations: planning AI workflows over Zoom data, deciding between MCP and REST, and defining a hybrid MCP architecture. It plans a Zoom MCP workflow and decides whether MCP alone should be used or whether a hybrid REST API + MCP architecture is called for, meaning a design where both handle parts of the work. Your undecided state is one of the cases it was written for.